**Settings > Capabilities** is where you add a website that Claude Science code should be able to reach from the virtual machine, the environment on your own computer where Claude runs code. After adding the site, start a new chat. On Team and Enterprise plans, an Owner adds the site in **Organization settings > Capabilities** instead. Adding sites needs Claude desktop app version 19.9903.1 or later.